The /marketing-monday command in the Claude Small Business plugin produces one page to start the week on growth. That page covers what's working, what customers are saying, and what competitors changed. To build it, /marketing-monday runs two skills, growth-pulse and review-reputation. Users on Pro, Max, Ultra, Team and Enterprise plans can add the plugin in Claude on the web or in the desktop app.